**Why does one imperfect case fail my whole eval command?**

*One case in my Claude Code plugin suite scored 0.9 and `claude plugin eval` exited 1. I thought the pass mark applied to the suite average.*

The pass mark applies to each case separately, and its default is strict. `--threshold <0..1>` defaults to `1.0`. A case passes when its with-arm score, meaning the score from runs with the plugin loaded, is at least the threshold. Any case below it makes the command exit 1, however well the others did.

A score of 0.9 is under the default of `1.0`, which explains your failure. To accept it, lower the threshold:

```bash
claude plugin eval . --threshold 0.8
```

With that setting, a case scoring exactly 0.8 also passes.